**Once each customer has a Claude user profile, they get billed separately, correct?** I'm hoping that creating profiles is all it takes to move the charges.

**Answer:** Creating profiles alone doesn't do that. On their own, user profiles on Claude Platform change neither billing nor pricing. Their job is to let Anthropic tell one end customer's requests apart from yours and from other customers'.

The connection to billing comes through a feature called Linked billing. If your platform uses Linked billing, the user profile is also how you identify the customer to bill. If it doesn't, rolling out profiles leaves your billing and pricing as they were.